Fiona's surf school is in Australia, and her silent partner lives in the United States. A plain dollar sign on a monthly report once left him asking which dollars she meant.

The close packet format in the month-end-prep skill of Anthropic's small-business plugin rules out that bare sign. It tells Claude to format amounts on the workbook's P&L (profit and loss) sheet as currency using the business's ISO code, the three-letter currency code, and never a bare symbol. The number formats look like this:

```
"AUD "#,##0.00
"GBP "#,##0.00
"USD "#,##0.00
```

If Fiona's business currency is Australian dollars, the first format applies and each amount is preceded by `AUD`. The format also says to show negative values in red, so a month with negative Net Income would show that figure in red.